**A coworker swears he calls a Claude model on Bedrock with no prefix at all and it works. Mine fails. Where can I see what's valid in which region?**

Look at AWS's Anthropic model cards. Each card gives the model's inference profile IDs on Amazon Bedrock (the base model ID with a routing prefix such as `us` in front) and the regions where each ID works. A card can also show regions where the base model ID works by itself, which may explain your coworker's result. In most AWS regions, the unprefixed ID fails with an HTTP 400.

Expect occasional mismatches with Anthropic's own table of prefixes. AWS adds prefixes over a model's life, so the table and the cards can differ.